Daily, weekly and quarterly are the three rhythms of one Anthropic sales leader's job: preparing for customer calls every day, rolling up a forecast for sales leadership every week, and working through territories and prospect lists across 4,000 accounts every quarter. "Each is a lot of work on its own and doing all three well used to be impossible," writes Travis Bryant, Anthropic's Head of US Mid-Market GTM (go-to-market). The tool he now runs that work through is Claude Cowork.